The SharedArrayBuffer debug checklist for Zoom Meeting SDK Web, found in the partner-built Zoom plugin for Claude, includes a check on response headers. It says to verify that the headers required for cross-origin isolation are present on all relevant responses, and it names three kinds: HTML, JS and WASM. The same reference refers to these as the required COOP/COEP headers, which allow `crossOriginIsolated` to become true.